Text that must outlive any single Claude Managed Agents session has to be owned by something longer-lived than a session. The platform keeps such text at the workspace level, as a set of small documents that stay in place after sessions end. Sessions reach the set by naming it in their `resources[]` array when they are created. This workspace-scoped object is called a memory store, it is in public beta, and its ID carries the prefix `memstore_`.